Individual users of Claude for Education who do not self-serve in the Claude Help Center take their questions to the university's support channels, so the university needs somewhere for those escalations to go. The timing Anthropic recommends is prior to going live at the university. By then, administrators should have set up a documented support channel for any user escalations.